**Writing slash commands for a Claude Code plugin**

Slash commands in a Claude Code plugin are written in markdown with YAML frontmatter, where fields include `description`, `argument-hint` and `allowed-tools`. An author may also need dynamic arguments, file references, bash execution to gather context, and a scheme for organizing and namespacing several commands. For anyone creating such commands, defining their arguments or arranging them in a plugin, Anthropic's plugin-dev toolkit provides a dedicated skill named command-development.